**Is hill-climbing only for raising quality?**

*Our Claude-powered app already scores well on our eval, so I assume `/claude-api hillclimb` has nothing to offer us. Our real complaints are the bill and slow responses.*

That assumption is too narrow. Hill-climbing, meaning iterative improvement of the app against a fixed eval, is about moving a number, and the quality score is only one candidate. Pushing quality up is the usual goal, but driving cost or latency down while quality holds is just as common a target. Your case fits the second kind. The loop is the same: run the eval, change something in the codebase, run it again. What differs is how you judge a change, since you want a cheaper or faster app whose quality score has not slipped.